**How to produce and confirm a first baseline with the lite claude-api report**

This procedure suits an eval created through `/claude-api build-eval` when no variant (alternative version of the app) has been tried yet and the report comes from the claude-api skill's lite builder, `build-report-lite.mjs`.

1. **Decide whether to run again.** Compare the pilot, the earlier trial run, with the input set. If the set has 40 cases and the pilot ran all 40, its results serve as the baseline. If it ran 8, run the full set now against the model of interest, because the baseline number must cover every input.

2. **Build the report** from the flow directory:

   ```bash
   node "<base directory>/shared/evals/report/build-report-lite.mjs" .claude/hillclimb/<flow>/
   ```

   `<base directory>` is the "Base directory for this skill" displayed when the skill loads.

3. **Know what to expect.** A lone baseline makes `report.html` a pure eval viewer. It shows a per-case table, and the lite version gives trace-file links where the full viewer gives click-through transcripts.

4. **Read the header.** Its variant count and case count should match what was run, here one variant and 40 cases.

5. **Scan each per-variant column for numbers.** A blank column has two possible explanations. Either the runner's `grade` is not a `{metric_id: number}` dict, or every rep, meaning each repeated run, ended with a non-ok `status`.

The header counts and the filled columns are the lite report's checks; inspections of charts, diff drawers and transcript cards belong to the full viewer.